**Q: Twenty minutes ago I switched off "EFS eligible" for a customer, and `programs.efs` is still populated. Keep waiting?**

Don't just wait. On Claude Platform, `programs.efs` on a user profile (`Programs.Efs` in C# and Go) usually empties within seconds of removing the eligibility mark. Past 10 minutes, a remaining value means some Enterprise Frontier Safeguards (EFS) features might still be in effect, and you should contact your Anthropic account team.

One situation explains a lingering value: Anthropic also approved the customer's own application for EFS. Removing your mark doesn't end that approval, so the field can keep its value or get it back. For such a customer, moving their traffic off EFS is what ends EFS through your platform.